Walking into a networking conversation with informed questions, and knowing which of your experiences matter to the person across the table, takes research on the company first. After a career plan is in place, you can continue the same chat and ask Claude for a coffee chat prep sheet. It looks into how the company thinks about its product and where it stands against competitors, then writes out questions to ask and background points worth raising.